Enterprise Frontier Safeguards (EFS) gives a company's eligible customers access to supported Claude models while their safety data stays in a bucket held by the company or the customer. Two platforms restrict this to the same three models. On Amazon Bedrock (bedrock-runtime) and on Claude Models on Google Cloud (Google managed), EFS for customer traffic works with Claude Fable 5.2, Claude Fable 5.1 and Claude Fable 5. Support on both is in beta through the Messages API. Each platform has setup steps of its own, and a company begins by following them.